**The roadmap from `research-start` lists a practice guide and some CLE materials. Those are meant to go in my memo as citations, aren't they?**

They aren't. In Anthropic's legal-clinic plugin, the `research-start` skill labels that part of the roadmap "Secondary sources (for framework, not to cite)". Their job is to orient you, so that you have the framework before diving into primary sources. The skill's landlord-tenant example suggests a state practice guide (with a note to check the clinic library), relevant CLE materials, and law review notes on the specific issue if it is contested. Read them to understand the area, then move on to the primary sources.